**`forgottenRoots` in the srt Windows profile grant**

`forgottenRoots` names the write roots that the profile grant of Anthropic Sandbox Runtime (srt) on Windows (alpha) forgot during a run. A write root kept from an earlier session is forgotten when it is an exclusion, lies inside one, or lies above one, and it is named in both the output and the result. Its inheriting allow would otherwise reach the excluded store. A session that asks for such a root is refused anyway.